**Nothing showed up when I pasted my token, and once I hit Enter with no input. Did I break the token storage command for our Claude Enterprise MCP tunnel?**

Neither case is a fault. The commands for connect tokens and setup tokens are built alike. Here is the Helm setup token version:

```bash
(
  printf 'Setup token: '; read -rs TOKEN; echo
  [ -n "$TOKEN" ] && printf %s "$TOKEN" |
    kubectl -n mcp-tunnel create secret generic tunnel-setup \
      --from-file=setup-token=/dev/stdin
)
```

The parentheses start a subshell, and `read -rs TOKEN` reads silently, which explains the blank prompt. The test `[ -n "$TOKEN" ]` means an empty entry stores nothing, so run the command again. A non-empty token goes through `printf %s "$TOKEN"` into a command reading `/dev/stdin`, which is `kubectl` on Helm and `sudo install` on Docker Compose.